**Finding per-case scores for an extra hillclimb page**

To put a score for each eval case on a custom results page in a `claude-api` skill hillclimb, first consider whether the report builder can run. On a machine that has neither `node` nor `bun`, it cannot, and the fallback is to calculate the scores from `results.jsonl` using the builder's method. Otherwise, run the builder and read the scores from the file it writes, `trajectory/scores.tsv`.